To get the text of one saved file, a Claude 4 or later model sends the application a request that names the file's full path:

```json
{
  "type": "tool_use",
  "id": "toolu_01D5E6F7G8H9I0J1K2L3M4N5",
  "name": "memory",
  "input": {
    "command": "view",
    "path": "/memories/customer_service_guidelines.xml"
  }
}
```

To see what the directory holds, it sends the same shape with `path` set to `/memories`. The `command` value is identical in both cases: `view`, from the memory tool on the Claude API.